Two colleagues at an insurance software vendor are deciding who should attend a session on lowering their AI bill. Hana administers the tools that employees use, and Dmitri writes the code for a customer-facing agent. Each suspects that the hour is meant for the other.

The webinar "Tokenomics on AWS: Control and optimize your Claude spend," scheduled for October 21, 2026, has a part for each of them. Anthropic and AWS will walk through two before-and-after cost comparisons. The first concerns Hana's work: admin setup, spend controls and default model settings for Claude Code, Claude Enterprise and Claude Desktop on Amazon Bedrock. The second is for builders on the Claude API, like Dmitri, and shows how to measure cost per completed task for an existing agent, use Claude Code to find savings, and measure again. They both plan to attend.